**IBM Guardium and the Claude Compliance API**

IBM Guardium is one of the integrations available for Anthropic's Claude Compliance API, which serves Claude Enterprise plans and Claude Platform customers. Guardium helps organizations monitor data access and usage by agentic AI systems and helps ensure that autonomous activities remain within approved security boundaries. It offers ready-to-use templates, customizable policies, continuous audit workflows, and compliance reporting aligned to frameworks such as EU AI Act, AIDA, PCI, SOX, HIPAA, GDPR, and CPRA.